**Specification: time markers in a Claude API agent loop**

This specification describes the two prompt additions that Anthropic tested on Claude Opus 5.5 to make agents finish sooner: a fixed sentence and a running clock.

**1. Sentence.** The text is:

```
Time matters here: do not spend time that can be avoided, and the earlier a correct result is obtained, the better.
```

It closes the task in the agent's first `user` message and is separated from the task by a blank line.

**2. Clock format.** A clock states the elapsed time in whole seconds, for example `[elapsed 252s]`.

**3. Clock frequency.** The harness adds one clock before each request. The first request gets one too.

**4. Clock position.** The clock always ends the newest `user` message, in one of two ways:

| Message | Position of the clock |
| --- | --- |
| First request | A separate text block that follows the task |
| Message carrying tool results | The end of the last tool result's text, after a blank line |

**5. History.** Clocks from earlier requests remain where they were written, which lets the next request match the cached prefix. The system prompt is never edited.

**6. Teams.** Where a lead agent starts helper agents, each helper's brief also ends with the sentence, and all agents share a single clock.

**7. Measured behavior to note.** In Anthropic's measured team runs, a helper's report was delivered to the lead as its own message, placed after the clock. It was not part of the last tool result.